**Q: How do I start up the Zoom Video SDK in C++ on Windows, and how do I tell that it worked?**

The Windows Session Join Pattern example in the Zoom plugin (Anthropic's knowledge-work-plugins repository) does it in three steps. It calls `CreateZoomVideoSDKObj()` to obtain an `IZoomVideoSDK*`, kept in the global `g_sdk`, and treats a null pointer as failure. Next it fills a `ZoomVideoSDKInitParams` struct with settings. Then it passes that struct to `initialize(params)`, which has succeeded when the return value is `ZoomVideoSDKErrors_Success`; any other value is printed as an error.

```cpp
g_sdk = CreateZoomVideoSDKObj();
if (!g_sdk) {
    return false;
}

ZoomVideoSDKInitParams params;
params.domain = L"https://zoom.us";

ZoomVideoSDKErrors err = g_sdk->initialize(params);
if (err != ZoomVideoSDKErrors_Success) {
    std::cerr << "SDK initialize failed: " << err << std::endl;
    return false;
}
```